**Routing vocabulary for Claude in Amazon Bedrock, illustrated with Asia Pacific**

Claude in Amazon Bedrock serves the Messages API on the `bedrock-mantle` endpoint, and three terms describe where a request can be routed.

A *global endpoint* routes dynamically across all available regions. It aims at maximum availability and adds no pricing premium. The models it serves are Claude Fable 5.1, Claude Fable 5, Claude Opus 5.5, Claude Opus 5, Claude Opus 4.8, Claude Opus 4.7, Claude Sonnet 5.5, Claude Sonnet 5, Claude Haiku 5.5 and Claude Haiku 4.5.

A *regional endpoint* resolves to the single AWS region that the caller specifies. It exists for data-residency requirements and is priced 10 percent above a global endpoint.

An *inference profile* routes across multiple regions within one geography. Four exist: US, EU, JP and AU.

Asia Pacific shows how unevenly these options are spread. Its nine regions all offer Global, as does every one of the 27 regions where the Messages API is available. Tokyo (`ap-northeast-1`) and Osaka (`ap-northeast-3`) add JP, while Sydney (`ap-southeast-2`) and Melbourne (`ap-southeast-4`) add AU. The remaining five offer nothing beyond Global: Seoul (`ap-northeast-2`), Mumbai (`ap-south-1`), Hyderabad (`ap-south-2`), Singapore (`ap-southeast-1`) and Jakarta (`ap-southeast-3`).

The label "In-region only" marks a region that supports direct single-region routing without an inference profile. Tokyo and Melbourne carry it, and Osaka and Sydney do not. Worldwide, seven regions have the label, and the five outside Asia Pacific are N. Virginia (`us-east-1`), Ohio (`us-east-2`), Oregon (`us-west-2`), Ireland (`eu-west-1`) and Stockholm (`eu-north-1`).